Does getting schema-matching JSON from Claude depend on the cloud that an application runs in? Developers on AWS can use Amazon Bedrock, its bedrock-runtime variant, or Claude Platform on AWS. Those on Google Cloud can use Claude Models on Google Cloud in either form, Anthropic managed or Google managed. Microsoft Foundry and the Claude API itself are covered too. All of these platforms offer the feature named structured outputs, and all list it as stable.